Student-generated data that stays inside the company's own secure infrastructure, out of reach of external AI providers, is how Chief AI Scientist Ran Liu describes data handling for one reading product. Liu also says the data is never shared with public AI models or third-party foundation models, nor used to train them, and stressed how critical this is when building technology for young students. These claims about private, secure AI systems concern Amira and appear in Anthropic's case study on Amira Learning.